**Q: Which parts of the market-researcher managed agent get CapIQ and FactSet access, and with what tools?**

In the `market-researcher` managed-agent template in Anthropic's anthropics/financial-services repository, CapIQ and FactSet go to the middle tier: the `comps-spreader` worker and the orchestrator. Both connectors are read-only. This tier's tools are `Read`, `Grep`, `Glob` and `Agent`.

Neither `comps-spreader` nor the orchestrator touches untrusted documents, which the template defines as third-party reports and issuer materials. Those are read only by `sector-reader`, a worker with no connectors. The third tier, `note-writer`, also has no connectors, so `comps-spreader` and the orchestrator are the only parts of the template connected to CapIQ and FactSet.